**Sensitivity tables across five deal variables**

Entry multiple, leverage, exit multiple, growth and hold period are the five dimensions along which a private equity (PE) deal's returns can be modeled in scenarios. A sensitivity table shows how two return measures, IRR (internal rate of return) and MOIC (multiple on invested capital), change across those scenarios. Building such tables quickly for PE deal evaluation is the role of `returns-analysis`, a skill in the Valuation Reviewer plugin listed in the Claude marketplace on claude.com.